**`TIME_LIMIT` and the `race.jsonl` run in the Claude Cookbooks**

`TIME_LIMIT` is the 60-second limit in the Claude Cookbooks latency optimization notebook. The final run stored in `race.jsonl` had no time limit, and 49 of its attempts went past 60 seconds, all on Haiku 5.5 at `high` effort. The file keeps them as they ran. The notebook reads the file with this argument:

```python
stop=TIME_LIMIT
```

Each such attempt is then scored as `run_task()` would have left it: stopped at 60 seconds, with nothing recorded, so wrong.